**Q: After I send a prompt to Claude via Amazon Bedrock, what comes back?**

AWS Bedrock replies with an assistant message, which is the message containing the text that the chosen Claude model generated. Your server's Bedrock client sends a user message and a model ID, the model named by that ID (Claude Haiku or Claude Sonnet, for example) processes the request, and the generated response arrives inside the assistant message. If the user message was "Define quantum computing", the assistant message holds the model's explanation of quantum computing. In a typical chat application, it is delivered to your server, which passes the response on to the browser.